**I'd guess only the newest version in each family handles Resumable Messages. We pin `claude-sonnet-5` and `claude-fable-5`. Must we upgrade?**

Both of those work, so no upgrade is needed for this feature. The Resumable Messages beta (header `resumption-2026-10-08`) on Claude Platform supports several versions in most families:

- **Fable:** `claude-fable-5`, `claude-fable-5-1`, `claude-fable-5-2`
- **Mythos:** `claude-mythos-5`, `claude-mythos-5-1`, `claude-mythos-5-2`
- **Opus:** `claude-opus-4-8`, `claude-opus-5`, `claude-opus-5-5`, `claude-opus-5-6`
- **Sonnet:** `claude-sonnet-5`, `claude-sonnet-5-5`, `claude-sonnet-5-6`
- **Haiku:** `claude-haiku-5-5`

Haiku is the only family with a single supported model, and `claude-opus-4-8` is the only supported model numbered below 5.